Readers of Ngozi's research dashboard sometimes see the same sentences twice. It happens when her code continues a paused reply using the token that the reply returned, and she has been comparing strings to strip out the repeats.

The beta Claude Messages API marks such output directly. A `content_block_delta` stream event, which delivers one increment of a content block, has an optional boolean named `replayed`. Its value is `true` when the response that returned the token already showed this output.

Ngozi can drop the string comparison and check the flag before drawing text on screen. Because the field is optional, her JavaScript has to cope with events that lack it:

```javascript
if (event.type === "content_block_delta" &&
    event.delta.type === "text_delta" &&
    event.replayed !== true) {
  display(event.delta.text);
}
```